**Prompt caching and its one condition (Claude API)**

Prompt caching lets the Claude API cache large context that is sent again and again, such as a system prompt built around a big document, and it can reduce costs by up to 90%. The condition is that the prefix, the leading part of the request, stays identical between calls. Caching works as a prefix match: when any byte in the prefix changes, everything after that byte is invalidated. In the Python SDK, a top-level `cache_control` enables it.

```python
response = client.messages.create(
    model="claude-opus-5-6",
    max_tokens=16000,
    cache_control={"type": "ephemeral"},
    system="You are an expert on this large document...",
    messages=[{"role": "user", "content": "Summarize the key points"}]
)
```